**Update Workspace Member (Claude API)**

Update Workspace Member is the Claude API operation for updating a member of a workspace, and its HTTP method is POST:

```
POST /v1/organizations/workspaces/{workspace_id}/members/{user_id}
```

In the path, `{workspace_id}` stands for the ID of the workspace and `{user_id}` for the ID of the user. The operation is part of the organization Workspace Members resource, where it shares this path with Get Workspace Member (GET) and Delete Workspace Member (DELETE).